The UI Integration Guide for Zoom Video SDK Windows is a document in the partner-built Zoom plugin, kept in the GitHub repository anthropics/knowledge-work-plugins. Among its topics are C++/CLI wrapper patterns for .NET integration, which let a C# app use a native C++ library. Four of them are numbered 3 to 6: Pattern 3 uses `gcroot<T^>` for native-to-managed callbacks, Pattern 4 pairs a destructor with a finalizer to implement IDisposable, Pattern 5 handles string conversion, and Pattern 6 handles array and buffer conversion.